**Q: What does the webhook handler look like when Zoom says a recording is ready? Which fields do I read?**

In the example handler from the Zoom plugin's Recording Download Pipeline (anthropics/knowledge-work-plugins), the code first pulls `event` and `payload` from the request body. When `event` equals `recording.completed`, it takes `uuid`, `recording_files`, `host_email` and `topic` from `payload.object`. It then loops over `recording_files`, passing each file to `uploadToS3`, the example's function that downloads from Zoom and uploads to S3. Finally it answers with HTTP 200.

```javascript
app.post('/webhook', async (req, res) => {
  const { event, payload } = req.body;

  if (event === 'recording.completed') {
    const { uuid, recording_files, host_email, topic } = payload.object;

    for (const file of recording_files) {
      await uploadToS3(file, uuid, topic);
    }
  }

  res.status(200).send();
});
```